"Research before answering" is a rule in the wage-hour-qa skill of Anthropic's employment-legal plugin (anthropics/claude-for-legal). It tells Claude to identify the currently operative rule for the jurisdiction and question, and to cite the controlling primary source, meaning a statute, regulation, wage order or case, with a pinpoint cite. Claude also notes the effective date and whether the rule was recently amended, is indexed or is in litigation, then states the rule in one paragraph tied to the cite. If it cannot verify current law, Claude is to say so and flag the point for attorney verification.